Kofi freelances for a community radio station and is writing a Windows app that feeds a live panel's picture and sound into his own processing. The panel's host pays for a good account, so Kofi assumes that nothing else is required.

The account is only one requirement of three. Raw Streaming is the Zoom Windows Meeting SDK method that gives raw data under live streaming permission, and the Windows guide in the Zoom plugin for Claude says that all of these must hold:

- The current user has raw live streaming permission.
- The meeting host has a Pro, Business, Education, or Enterprise account.
- The meeting host is licensed for live streaming.

Two of the conditions concern the host and one concerns the user that the app runs as. Kofi has to check the host's account type and live streaming license, and also obtain raw live streaming permission for his app's user.